Maintaining root-installed copies of two programs on every server has become a chore for Lucía, who runs IT for a small animation shop. Her new Linux hosts let users run programs from their home directories, so she wants Claude Desktop to handle SSH remote sessions the way it did before.

She can turn off `sshHostProgramsPreinstalled`. Lucía sets the key to `false` through device management and has users quit and reopen Claude Desktop. If she held Claude Desktop updates only for this key, she releases them.

Claude Desktop then puts the remote server and Claude Code in home directories again. It can no longer use hosts that don't run programs from there, such as an older server with a `noexec` home mount. Turning the key off also interrupts running work and can apply without a restart, so she warns users and picks a time when nothing runs on the hosts.